**Test link only**, a status in the Claude Console's **Sign-up with Claude** column, also covers connectors that have passed review. An approved connector keeps this status until Anthropic turns on the **Continue with Claude** dialog box, part of the signing in with Claude beta. Don't submit an approved connector again. Contact Anthropic support to learn whether yours was approved.